After a verified company switched its patch-note summarizer from Claude Sonnet 5.6 to Claude Mythos 5.2, the developer went looking for a way to stop the model from reasoning before these simple answers. Her requests had never set anything about reasoning.

Claude Mythos 5.2 uses adaptive thinking, in which the model decides how much to think, and on this model it is always on. The control that she does have is the effort parameter, which steers that amount. Its default changed with the switch. On the Claude API, effort defaults to `high` for Claude Mythos 5.2 and Claude Fable 5.2, but to `medium` for Claude Opus 5.6, Claude Sonnet 5.6 and Claude Haiku 5.5. A request that omits effort therefore moved from `medium` to `high`. Setting effort explicitly to `medium` restores the earlier value, and since thinking effort affects latency, she should measure again afterwards.